**Q: Managed Agents Outcomes: how do I tell the session what to build and how to judge it?**

Use the `user.define_outcome` event, which is part of the Claude Managed Agents beta. It hands the session two things, each with a different reader. The first is a description of the deliverable, which the writer agent reads. The second is a rubric, which is read by the grader, the separate agent that checks the writer's output. In the Claude Cookbook Outcomes guide (May 3, 2026), the description asks for a brief on the unit economics of public DC fast charging in the United States covering seven topics. The rubric defines what counts as sufficient coverage for each topic and how to verify citations.